Ravi, a finance analyst, plans to ask Claude in a cross-team Slack channel to pull notes on an in-progress deal from his own email. He reasons that Claude filters sensitive material automatically and will notice that half the channel can't open those messages.

That reasoning fails on both counts. Claude Tag does run a sensitive-content check on results from personal connectors, the tools on a member's own claude.ai account, but the check is a screen and not a guarantee. It also doesn't consider whether other people in the channel have the same access as the requester, and whatever posts to the thread is readable by everyone there.

For a sensitive topic like this one, Ravi should choose **Allow with review**, which shows him every result before it posts. He should also use judgment about whether the deal notes belong in a shared channel at all.